**Putting certificates back during a `data/` rebuild**

The certificate step of rebuilding `data/` without a backup, on a Claude Enterprise MCP tunnel running on Docker Compose, has four cases:

- Your own certificate authority (CA) is copied in on the first host.
- Your own server certificate is copied in on any host.
- A CA that setup created calls for running setup with a new token on the first host.
- An added host copies the certificate from the first host instead, unless you use your own server certificate.